A deal's stage or value is never to be written without approval, even when the CRM is only a spreadsheet; Claude proposes field changes instead. Other upkeep includes logging activity from email, calendar and transcripts, refreshing Last contact and Last activity automatically, drafting follow-ups for deals that have gone quiet, and keeping the queue current. These are the modes, approval gates and rules used for HubSpot, carried over unchanged to the lightweight CRM by crm-autopilot, a skill in Anthropic's Small Business plugin.